The eSafety Commissioner, Australia's independent online safety regulator, has a public awareness function. It covers four topics: online safety issues, how to prevent risks, how to deal with harms, and the best pathways to support. Anthropic summarizes this function in the Claude Help Center and points to the Commissioner's website for further information.